**Archive versus delete for a Managed Agents environment: same thing with different names?**

They differ in effect and in when they are allowed. Both are beta methods on `$client->beta->environments` in the Claude PHP SDK. Archiving makes the environment read-only and lets existing sessions continue. Deleting works only if no sessions reference the environment.

```php
// Read-only; existing sessions continue
$client->beta->environments->archive($environment->id);

// Only if no sessions reference it
$client->beta->environments->delete($environment->id);
```

Suppose you have moved to a newer environment while a few Claude Managed Agents sessions still run in the old one. Delete isn't available in that state, and archive is the call to use. An environment that no session references can be deleted.